An infrastructure engineer prefers clean environments, so his company start-up script wipes all variables and restores a short approved list before starting the program. Since he pointed Claude Code at it, the sessions it starts are broken and `/status` reports a launcher mismatch.

The allow list is the cause. A corporate launcher configured with `CLAUDE_CODE_PROCESS_WRAPPER` (Claude Code v2.1.208 or later, ignored on Windows) must forward every inherited environment variable to `exec`. Claude Code carries essential state that way: per-session authentication tokens, the model and provider selection, and `CLAUDE_CODE_PROCESS_WRAPPER` itself. Rebuilding the environment from a list loses them.

Adding variables is permitted, so the script can still inject credentials. He should remove the wiping step, export his extra variables on top of what was inherited, and end with `exec "$@"`.